**Office developer extras are on and Safari's Develop menu is enabled, so that should be everything I need to inspect the Claude add-in on Sonoma, right?**

No, one step remains. On macOS Sonoma and later you also have to open the macOS Developer Tools allowlist: go to System Settings → Privacy & Security → Developer Tools and toggle **Terminal** on. The claude-for-msft-365-install plugin's debug command calls this gate 3 for inspecting the Claude Office add-in. Skip it and Safari's Develop menu shows "No Inspectable Applications", even though gate 1 (Office developer extras) and gate 2 (the Develop menu) are both open. The debug command describes gate 3 as the one everyone misses.